Right after a dependency upgrade, Malik's sync job stops compiling. The job matches Anthropic user profiles to rows in his company's customer database, and three fields that it reads have disappeared from the types.

The cause is version 1.18.0 (2026-12-07) of the Anthropic TypeScript SDK, which removed those fields from the beta user profiles resource. Each one has a replacement:

- `trust_grants` and its type were removed; use `programs`
- `external_id` was removed; use `external_user_details.reference_id`
- `external_user_onboarded_at` was removed; use `external_user_details.onboarded_at`

Malik renames the three reads in his job. He also checks whether any call passes the beta value `user-profiles-2026-08-18` or `user-profiles-2026-09-04`. Passing either one returns that older format, and the 1.18.0 types do not describe it, so the response would not match what his code was compiled against.